The owner of a small bakery, Ingrid, wants Claude to write newsletter blurbs that sound like her: warm, slightly dry, never gushing. She has spent an evening trying to define that voice in words, and her instructions now run long without capturing it.

Examples in the prompt, meaning sample input/output pairs given to Claude, suit this problem because they show rather than tell. Instead of describing exactly what she wants, Ingrid can demonstrate it directly. This makes prompts more reliable and helps Claude understand subtle requirements that are hard to express in instructions alone.

```
<sample_input>
New item: cardamom buns
</sample_input>
<ideal_output>
Cardamom buns are here. We ate the first tray ourselves, strictly for quality control.
</ideal_output>
```

One pair like this is one-shot prompting; adding more pairs for other kinds of announcements makes it multi-shot.